A game studio is building an internal dashboard that shows which Claude resources exist across its projects. The dashboard should look and never change anything. Its developer has begun a hand-kept list of every safe permission and finds the list tedious to maintain.

The naming of IAM actions on Claude Platform on AWS makes that list unnecessary. Action names use the AWS `VerbNoun` convention, as in `GetFile`, `ListModels` or `DeleteSession`, and the verbs are assigned so that two wildcards mark out a clean read-only boundary:

```text
aws-external-anthropic:Get*
aws-external-anthropic:List*
```

Allowing these two patterns gives the dashboard's role read access without write access. Read-only is still broad, though. `GetFile` permits downloading a file's content, and `GetSession` permits reading a session's conversation history, so the dashboard's role could reach more than names and metadata.